**We're only stepping up from Claude Opus 5.5 to Claude Opus 5.6. Do we really need to think about the model declining requests, or is that just for big version jumps?**

It is for everyone. Planning for refusals and setting up a fallback is a Claude Opus 5.6 migration step for Messages API code from every starting model, Claude Opus 5.5 included. It has two parts: decide how your application deals with a refusal, and put a fallback in place. Teams coming from Claude Sonnet 5.5 or Claude Sonnet 5.6 have a connected item, which is to replace any Sonnet model that they name as a fallback or as an advisor.